A travel-planning app stores each user's chat in its own database. Its backend developer wants Claude to shorten long itinerary conversations automatically, but she expects that a summary written on the server would live there and need a separate lookup, so she starts sketching a sync job.

Threshold compaction works differently. In this beta Messages API feature, available on select models such as Claude Opus 5.5, the API summarizes older context once a token threshold is reached. Server-side compaction results are returned in the API response and round-tripped statelessly: the result comes back to the app and travels with the conversation on later requests.

She can drop the sync job and save the returned compaction result with the rest of the chat. Opting in takes the `compact-2026-01-12` beta header plus a `compact_20260112` edit inside `context_management.edits`.